During a pilot rollout, a platform engineer edits Claude Desktop's managed settings many times a day. After each edit he messages the testers and asks them to quit and reopen the app, because he does not know when a running copy will notice the change.

A running Claude Desktop already looks for a changed managed configuration on a timer. The key `configRecheckIntervalMinutes`, called "Configuration re-check interval" in the app, sets the minutes between those checks. It is an integer from 2 to 30, the default is 10 (a blank value also means 10 minutes), and it is available since version 1.46388.1. For the pilot he sets it to `2`, the shortest interval allowed.

Some changes still need a restart. Such a change starts the countdown set by `relaunchEnforcementHours`, the number of hours users can keep working before a restart dialog blocks the app, which is 24 by default.